An inherited PHP project that uploads files for Claude may still attach a beta header to its Claude Files API requests. Current code has no need for one: on Anthropic PHP SDK 0.43.0 or later, `$client->files` reaches the Files API directly, as the API is no longer in beta. When moving such a project over, the header to look for and stop sending is `files-api-2025-04-14`.